**One request in place of tabs, spreadsheets and Word formatting**

Priya, an associate at a small equity fund, builds each company memo the same way. She opens six browser tabs, copies quarterly figures into a spreadsheet, and then spends an evening formatting a Word file from a blank page.

Claude can do this whole job in one conversation once it is connected to her financial data platforms. Priya asks for the data in natural language, and Claude queries the platforms, calculates growth rates and margins, and compares competitors. The analysis comes with source citations, and Claude then generates a Word document ready for investment committee review.

The workflow uses capabilities available to Claude Enterprise customers. The financial data connectors, which link Claude to providers such as Daloopa and S&P Global, may require existing subscriptions or licenses with those providers.